An agent that files job applications clicks "Apply". The site spawns a new tab, and then your automation times out, so the click counts as a failure. Where does the new tab get mentioned?

With the browser use tool (`browser_toolset_20260801`), it isn't mentioned on the failed result. An error result has `is_error: true`, explanatory text and the echoed `toolset_name`, and it carries no `browser_state` block, the structure in which your application reports tabs. Since `tab_opened` entries live in that block's `state_changes`, a tab opened during a failed call gets no `tab_opened` entry at all.

The tab surfaces through the inventory instead. On the next successful result, include a `browser_state` block whose `tabs` list contains every open tab, the application tab among them. If that result also has text, the API normally shows the list in its `Tab Context` footer.